Investment advice, personalized recommendations, suitability determinations, portfolio allocations, target prices and rankings are outside what Anthropic's advisor plugin provides, by Anthropic's own statement. Recommendations about any security, investment, financial product, transaction, counterparty or strategy are excluded as well. What the plugin does is support professional workflows, as set out in the disclosure for Claude for Financial Advisors.